**The `title` parameter of `fork_session()`**

`title` is an optional `str | None` argument of `fork_session()` in the Python Agent SDK, and it names the new session that the fork creates. A fork is a copy of another session's transcript. The default is `None`; in that case the SDK derives a title from the original session and follows it with `(fork)`.

```python
from claude_agent_sdk import fork_session, list_sessions

sessions = list_sessions(directory="/path/to/project", limit=1)
if sessions:
    forked = fork_session(sessions[0].session_id, title="Try the OAuth approach")
```